When an app built on the Zoom Apps SDK (`@zoom/appssdk`) needs to react to an event such as `onMeeting`, it supplies the event name together with a handler function that receives an `event` argument. To stop listening, it again supplies the event name and a handler. The Zoom plugin's `zoom-apps-sdk` skill in anthropics/knowledge-work-plugins shows the pair this way:

```javascript
zoomSdk.addEventListener('onMeeting', (event) => { ... });
zoomSdk.removeEventListener('onMeeting', handler);
```

Registration is done by `zoomSdk.addEventListener`, and removal by `zoomSdk.removeEventListener`.